**We want Claude to follow different instructions on certain models. Do we really have to edit the CLAUDE.md in every repo?**

A PostModelSwitch hook avoids that. Claude Code runs this event after the session's model changes, and its purpose is giving Claude model-specific guidance, such as an organization-wide instruction that applies only on certain models, without touching each CLAUDE.md file. Plain-text stdout from a hook that exits 0 is delivered to Claude with the next request after the switch.

Two limits apply. The event requires Claude Code v2.1.251 or later. It also can't block anything, since the model has already changed by the time it runs. To stop or confirm a requested switch, use the PreModelSwitch event, which runs beforehand.